**Runbook: the transparency log after your organization leaves Access Transparency**

Use this runbook when an organization stops using Access Transparency and someone asks what becomes of its transparency log, the beta append-only record of access events served by the Compliance API.

**Expect no deletion.** Leaving removes nothing. The same endpoints keep serving the log, and if Access Transparency is enabled again later, new events continue that log. Anthropic deletes no entries and sets no expiry, and the log outlives even the deletion of the organization, because removed entries are exactly what it is built to reveal. You cannot delete or amend an entry either, since every endpoint is read-only. The leaf fields of each event, stored in entry bundles, last as long as the log does. The copies of these events on the Activity Feed follow a different rule, the feed's 6-year retention.

**Confirm that the log is still served.** With the Compliance API enabled, send an organization-level Compliance Access Key in `x-api-key` together with the `anthropic-version` header:

```bash
curl --fail-with-body -sS \
  "https://api.anthropic.com/v1/compliance/transparency_log/checkpoint" \
  -H "x-api-key: $ANTHROPIC_COMPLIANCE_ACCESS_KEY" \
  -H "anthropic-version: 2026-10-21"
```

The response is the latest checkpoint, the signed statement that commits to the log's contents.

**Do not blame a `404` on leaving.** Look instead for a missing key, a key that is neither a Compliance Access Key nor a Console Admin API key, a position that is not available, or a valid key with no log to read. That last case covers an out-of-scope organization, a nonexistent one and one whose log was never created, and the API deliberately makes the three look alike.

**Preserve your saved checkpoint.** The last checkpoint you verified belongs in durable storage, because it is what lets a later run show consistency since you began watching and not only on that day. The recommended verification cadence is at least daily, with hourly a reasonable choice.